A training coordinator made an onboarding checklist as an artifact in Claude. Now near-identical versions circulate under other people's names, and two new hires say they could not open a link. She worries that someone altered her original.

Three types in the Compliance API feed, `GET /v1/compliance/activities`, sort this out. `claude_artifact_created` is recorded when an artifact is created. `claude_artifact_duplicated` is recorded when a user copies an artifact they could view into a new artifact that they own. The actor is the user who made the copy, and duplication does not modify the source artifact, so those copies left her checklist untouched.

For the new hires' complaint, her administrator filters `activity_types[]` on `claude_artifact_access_failed`, which records a failed attempt to access an artifact.